`anthropic.NewClient()` in Go, `AnthropicOkHttpClient.builder()` in Java, `AnthropicClient` in C# and `Client::builder()` in Rust create the standard Anthropic SDK client. Each can call Claude on Amazon Bedrock's `bedrock-mantle` endpoint once given the base URL `https://bedrock-mantle.{region}.api.aws/anthropic` and a bearer token.

| Language | Base URL | Bearer token |
| --- | --- | --- |
| Go | `option.WithBaseURL()` | `option.WithAPIKey()` |
| Java | `.baseUrl()` | `.apiKey()` |
| C# | `BaseUrl` | `ApiKey` |
| Rust | `.base_url()` | `.api_key()` |

Clients configured like this support bearer-token authentication only.